**User profiles on Bedrock runtime: supported for every Claude model? And where does the ID go?**

They are supported, but not for every model. On Amazon Bedrock's `bedrock-runtime` endpoint, which serves the `InvokeModel` and `Converse` APIs, Claude's user profiles feature works only on models that accept a user profile ID. Check that your model is one of them first. The ID belongs in the request body. A header is the wrong place for it on this endpoint, so move the ID into the body if shared request code currently sets it as a header.